**First time using the Claude Tag API from Python. After removing a credential I'd like to log which one went away. What does the call give back?**

It returns an object whose `bundle_credential_id` is the ID of the credential you deleted. Pass the credential's `apc_` ID positionally, and pass the `capp_` ID of its Bundle (the Claude Tag object that holds credentials for outside services) as `bundle_id`:

```python
import anthropic

client = anthropic.Anthropic()

deleted = client.beta.organization.claude_tag.bundles.credentials.delete(
    "apc_01SvpyRQK3nN6eH9uhRA7n1q",
    bundle_id="capp_011CZkZjLP1cWxj5EtMmdgbq",
)

print(deleted.bundle_credential_id)
```

This works for credentials that aren't read-only. One with `read_only` set to `true` must be deleted in claude.ai. Deletion is permanent, and the secret keeps working at the service. The API is in beta for Claude Enterprise organizations only, and your key needs `write:claude_tag`.